Who shows up as the author when an agent commits on a self-hosted Claude Managed Agents server? By default the name is `Claude` and the email is `noreply@anthropic.com`. To switch to something like `Build Agent` with `build-agent@example.com`, provide both values at once instead of only one. The name goes in `git.commit_author_name` (`CMA_GIT__COMMIT_AUTHOR_NAME`), and the address goes in `git.commit_author_email` (`CMA_GIT__COMMIT_AUTHOR_EMAIL`).